**Does turning off every connection keep conversations away from Anthropic?**

Disabling telemetry, updates, and non-essential services in Claude Desktop on third-party (3P) affects only the application's own connections. How prompts and responses are handled at the endpoint depends on the inference provider. An administrator can set every disabling key and still have conversations arrive at infrastructure that Anthropic operates. That is the case when the configured provider is the Claude API, Claude Platform on AWS, Claude Models on Google Cloud (Anthropic managed), or Microsoft Foundry.